**`Anthropic\Bedrock\Client` and its `fromEnvironment()` method**

`Anthropic\Bedrock\Client::fromEnvironment()` builds the Anthropic PHP SDK's client for Claude on Amazon Bedrock's `bedrock-runtime` endpoint. The client then sends a US regional (CRIS) request to Claude Opus 4.6 when `model` starts with `us.`:

```php
<?php

use Anthropic\Bedrock;

$client = Bedrock\Client::fromEnvironment();

$message = $client->messages->create(
    maxTokens: 256,
    messages: [
        ['role' => 'user', 'content' => 'Hello, world']
    ],
    model: 'us.anthropic.claude-opus-4-6-v1',
);
```

The request must reach a region that `us.` covers, such as `us-west-2`. API version `2026-10-21`, the latest SDK's default, is unsupported on Bedrock for models numbered 4.6 or lower and can produce a 400 error.